Flipping a toggle and then reading a feed is how a Claude Platform on AWS customer gets Access Transparency events, which record human access by Anthropic personnel. The **Compliance API** toggle lives at https://platform.claude.com/data-controls/compliance, the Claude Console's Compliance page, entered from the AWS Console under the Admin role. IAM must allow each step: `UpdateComplianceSettings` for the toggle and `ListComplianceActivities` for the Activity Feed. A single policy grants the pair, `AnthropicFullAccess`.